**Add the refused content, or just resend?**

Two uncredited retries can look alike and need opposite handling under fallback credit, the Claude Platform beta for retrying a refusal on another model. In the first, an agent ran server tools before Claude refused, and the retry started over. The request must change to include the refused `content`, and the outcome's reason is `continuation_only`. In the second, the API couldn't check the token, so the identical request should be repeated, and the reason is `temporarily_unavailable`. Both fixes work only within 5 minutes of the refusal.